`latency-optimize` is a subcommand of the claude-api skill, invoked as `/claude-api latency-optimize`. It runs a workflow that cuts the time a Claude API application needs to complete each task. Whatever follows the subcommand is read as the request, so the workflow begins from it and does not ask for it again. That text can be a path, a change to try, a target or a question:

```
/claude-api latency-optimize make it faster
```

A latency request phrased in ordinary words, with no subcommand typed, receives the same handling once it leads to this workflow.